**We run Claude Desktop through Amazon Bedrock, and Entra sign-in breaks on machines where the OS account broker isn't working. Any fallback?**

Yes, one shipped in the week of December 14–18, 2026 for Claude Desktop on third-party (3P), the setup in which Claude runs through a provider your organization chooses, like Amazon Bedrock. As an admin, you can have sign-in continue in the browser if the operating system's account broker is missing or fails. The option applies when people sign in with Microsoft Entra ID through that broker, either to your LLM gateway or to your proxy for Amazon Bedrock.